**Someone changed a Claude Tag channel's model in claude.ai and it vanished after our next Terraform run. And if we lock things with read-only mode, won't Terraform be locked out too?**

The revert is expected. The next apply of the Anthropic Terraform provider undoes changes made in claude.ai or Slack to five settings: `enabled`, `instructions`, `model`, `environment_id` and `guest_policy`. A setting you declare is restored, and one you omit is cleared.

Claude Tag read-only mode won't lock Terraform out, because it doesn't block the provider. It stops most outside changes, though not all, and an organization owner is the person to ask to turn it on. The Claude Tag API is in beta, for Claude Enterprise organizations only.